Port 443 is the port that an OpenTelemetry collector must use to receive telemetry from Claude Code cloud sessions in Anthropic-hosted environments, including Claude Tag sessions. The collector is served at an `https://` endpoint on that port, since the session's network blocks ports such as 4317 and 4318. A matching endpoint value in an `env` block looks like this:

```json
{
  "env": {
    "OTEL_EXPORTER_OTLP_ENDPOINT": "https://collector.example.com:443"
  }
}
```